**`claude --model claude-haiku-5-5`**

The command `claude --model claude-haiku-5-5` starts Claude Code on Haiku 5.5 when Claude Code is connected to Google Cloud's Agent Platform, formerly Vertex AI. It is run from the shell, with the `--model` flag carrying the Haiku 5.5 model ID. The minimum Claude Code version for this is v2.1.293.

```bash
claude --model claude-haiku-5-5
```